**Q: My MCP form has a date picker. It never comes back accepted from a Claude Code cloud session on my phone. Bug?**

That's expected. On Model Context Protocol (MCP) specification version 2026-07-28, cloud sessions in the Code tab of the Claude mobile apps show elicitation requests (forms and links) to the session owner who has the session open, if it runs on Anthropic-managed infrastructure. There, don't expect `accept` for a form with a `date`, `date-time`, or multi-select field. Plan for `decline`, `cancel`, or no second call. The form and time limits for Claude Code on the web also apply. In the Android app, a cloud session doesn't always show a form or link, so test your request at claude.ai/code.